A usage audit that reads only the top-level token fields undercounts any Claude Messages API request in which threshold compaction (beta `compact-2026-01-12`) wrote a new summary. Those two fields, `usage.input_tokens` and `usage.output_tokens`, omit the compaction step and total just the other sampling iterations. For the full number of tokens consumed and billed, whether for cost tracking or auditing, aggregate across all entries of the `usage.iterations` array.